A treasury analyst notices that year four of a forecast looks odd and that Excel keeps warning about a calculation loop. The 3-statement-model skill (model-builder plugin, Anthropic's anthropics/financial-services repository) names the common formula problems that Claude watches for. Mixed absolute and relative references can give incorrect results when a formula is copied across periods. Broken links to external files or deleted ranges produce #REF! errors. Division by zero in early periods, before revenue ramps, produces #DIV/0! errors. Formulas can also be inconsistent across projection columns, and Ctrl+\ finds the differences, which is a way to test the odd year-four column. The loop message is a circular reference warning. The skill lists these warnings among the issues to watch for, while noting that they may be intentional for interest calculations.